The Biosample Repository, in the example text for Section 10.1.4 of the FDA/NIH clinical protocol template in Anthropic's clinical-trial-protocol skill, stores de-identified biological samples with the participant's approval and as approved by local Institutional Review Boards (IRBs). The samples could be used to research the causes of the studied condition, its complications and other conditions for which affected people are at increased risk, and to improve treatment. The repository also receives a code-link that ties specimens to each participant's phenotypic data while the participant's identity stays blinded.